An executive compensation lawyer notices that no single memo on the target's employment agreements calls for a stockholder vote, yet the agreements taken together do. Would the closing list catch it? The closing-checklist skill in the corporate-legal plugin of Anthropic's claude-for-legal repository addresses this in Mode 2, the mode that ingests findings from other skills. It reads the latest `deal-team-summary` in the deal folder, an exec-tier brief that aggregates extraction findings, and reconciles that brief's closing-action items against the checklist. Anything flagged as requiring pre-closing action that is not already listed gets appended. The reason given is that the brief sometimes surfaces an item that a mechanical read of individual extraction memos would miss. The skill's examples are a §280G cleansing vote rolled up across multiple employment agreements and a composite consent package.